**The unlink endpoint and an archived operator**

The unlink endpoint disconnects a customer from a Linked billing (beta) app, but it needs the app's operator service account, the account that bills customers. After that account is archived, the endpoint can't do the job. Recovery therefore starts by unlinking each linked customer in the Claude Console. Before doing so, agree on a time with customers, because a person with the Admin or Billing role at each one has to link again.